An admin who needs a single detailed file showing what each user spent on each model in Claude Enterprise can download it as CSV from Analytics. The report can cover the month to date, the previous month, the last 90 days, or custom dates, with 90 days back as the limit for a custom range. Open the Overview tab of the Analytics page, find "How much is Claude costing?", and click "Export spend report."